**What's ActiveTax Technology?**

ActiveTax Technology® is 55ip's technology, named in the J.P. Morgan Asset Management (55ip) connector listing in the Claude marketplace. According to that listing, it enables advisors to do two things. They can generate personalized Tax Transition Proposals, which illustrate scenarios for moving a client's portfolio into a new investment strategy. They can also compare different realized capital-gain scenarios. Those comparisons are based on the client's investment preferences and the client's tax-budget preferences. The listing limits the connector capability to existing 55ip clients.